**There's a `server_tool_use` block with no matching result in my paused response. Am I supposed to supply a result for it?**

You don't write one. A `server_tool_use` block is Claude's call to a server tool such as web search, which the API runs rather than your code. When a Claude Messages API response stops with `pause_turn`, return its `content` as an `assistant` message exactly as received, and leave any `server_tool_use` block that lacks a result block in place. Use the same `tools`, and add no user message afterward.

Check one more thing: if the response includes a `container`, send that container's ID in the new request so that the turn keeps its files. On requests that enable Resumable Messages (beta), use the resumption token to continue instead.